A developer at a hotel chain builds a "never looked at" list of security controls by picking every entry with an empty sign-off field. A manager objects that she signed two of them herself.

She can be right. In the Claude Compliance API's security posture response (`GET /v1/compliance/organizations/{organization_id}/security_posture`), a `null` `attestation` does not prove that nobody attested, because only some attestations are shown. On manual controls, the response shows Completed and Accepted risk attestations. On automatic controls, every attestation it shows is an accepted risk. Other cases come back as `null`, such as a Failed attestation, a Completed attestation on an automatic control, or any attestation on an information-only control.

The Activity Feed also records attestations of the kinds that this response omits. The developer should consult it before reporting a control as untouched, or relabel the list "no attestation shown."